Once its weather tool returns a forecast, a sailing-trip planner on the Claude API needs Claude to rank the next three days by wind. Where should that request go?

It can go in a `user` turn placed after the `tool_result` block, the block that returns the tool's output. Embedding it in the forecast is the wrong place, because Claude is trained to treat instructions inside tool results as potentially untrusted third-party content. The order is:

1. The `tool_result` block, holding only the forecast data.
2. The instruction to rank the days, sent as the user.

Within a user message, `tool_result` blocks come before any text. One exception applies: if the previous `stop_reason` was `tool_use` and a server tool is still waiting, meaning its `server_tool_use` or `mcp_tool_use` block has no result block, send only the `tool_result` blocks. On supported models, a mid-conversation system message is an alternative.